Following a plugin from creation to removal in the activity feed of Anthropic's Compliance API (`GET /v1/compliance/activities`) means watching for four separate events. Each can identify the plugin through `plugin_id` and `plugin_name`, though either field may be null or left out. Creation is recorded as `claude_plugin_created` and deletion as `claude_plugin_deleted`. An update and a replacement are distinct activity types: the first is `claude_plugin_updated` and the second is `claude_plugin_replaced`.